**Where API clients, pools and caches belong in an SDK v2 MCP server**

API clients, connection pools, caches and configuration are built a single time, at module scope, in a Model Context Protocol server that follows the mcp-builder skill's Node/TypeScript guide for SDK v2. The function that constructs the server then reaches them through a closure instead of making its own copies. This arrangement serves one piece of the guide's advice, which is that the server factory stay cheap to run. That factory is `createServer()`, which the HTTP entry point `createMcpHandler` invokes for every request.